# Briefing: Effort and the Advisor Strategy on the Claude Platform

**Effort.** Developers on the Claude Platform can choose how hard Claude works on a given task, and the control for doing so is called effort.

**The advisor strategy.** This feature, which is in beta, involves more than one model. A faster, affordable model calls a more intelligent model to evaluate its plans or its work, with the aim of improving performance. Effort changes how hard a model works, whereas the advisor strategy brings in a second model as an evaluator.

**What customers reported about effort.** Two testimonials on Anthropic's Claude Platform page compare Claude Opus 5.5 at a lower effort level with Opus 5 at high effort.

- One customer, observing that financial firms need consistently correct outputs, ran Opus 5.5 at its lowest effort setting on its BigFinance Bench. It reported that Opus 5.5 beat Opus 5 at high effort and used about 60% fewer output tokens. The customer also found the answers shorter and better structured, and the slides denser and more in line with industry standards.
- Another customer tested Opus 5.5 at medium effort and said that it was the first model the company would default to at that level. In its testing, the model matched Opus 5 on high effort while producing 20 to 25% fewer output tokens.

**Reading the two results.** They differ in setting (lowest versus medium), in outcome (beat versus matched), and in token reduction. Each comes from a separate customer's own evaluation.